**Q: I assumed the Agent SDK Development Plugin had a single checker that handles any language. Is that right?**

No, there are two checkers, one per language. The Agent SDK Development Plugin, Anthropic's plugin for creating and verifying Claude Agent SDK applications, provides one command and two verifier agents:

- `/new-sdk-app` is the command, and it creates a new project.
- `agent-sdk-verifier-py` verifies Python Agent SDK applications.
- `agent-sdk-verifier-ts` verifies TypeScript Agent SDK applications.

A verifier agent inspects an application for correct setup and best practices. Which one applies depends on whether the project is written in Python or TypeScript.